To cut costs on thousands of browser-based price checks, a data engineer plans to stop her Claude Opus 4.6 agent from reasoning at all, assuming that will produce the least output. Anthropic's results point the other way. Its May 13, 2026 computer use best practices article reported that, in UI automation tests of Claude 4.6 models, low effort (the lowest level of thinking depth) used fewer total output tokens than disabling thinking entirely. The reason was that the model made fewer mistakes and needed fewer retry cycles. Low effort also matched or slightly exceeded no-thinking accuracy. Anthropic therefore called it the best option for cost-sensitive, high-throughput workloads. She passes these arguments to `client.beta.messages.create`:

```python
thinking={"type": "adaptive"},
output_config={"effort": "low"},
```